**Prefer in-line matches when scanning Inference hooks transcripts**

Searching within a line is the more dependable way for a Claude Enterprise Inference hooks server to find text in tool output. In Python, with a `tool_result` block named `block`:

```python
lines = block["content"].split("\n")
fragile = any(line.startswith("ERROR") for line in lines)
sturdier = any("ERROR" in line for line in lines)
```

The first check, like a multi-line pattern, can miss late async tool output. The cause is short text that the API can add for Claude, such as a prefix on each line of that output or a header in a result.